Prompt injection through a tool result, where tool output fed to Claude contains planted instructions, is cleaned up without removing the `tool_result` block. Its `tool_use` needs one, so only the content changes: swap it for a short note, such as "Content removed: injected instructions." Delete every `thinking` and `redacted_thinking` block that follows, since each can repeat the injected text. Finally, review the tool calls made since that result and undo the ones that need undoing.